**One case across a semester with /client-comms-log**

The legal-clinic plugin (Claude for Law School Clinics), published in Anthropic's GitHub repository anthropics/claude-for-legal, serves clinics whose students turn over every semester. Its /client-comms-log skill keeps one append-only record per case, with dated entries for calls, emails, texts, letters, in-person meetings and voicemails. Each entry states direction, medium, summary and action items. The timeline below follows the log through the life of a case.

**After every contact.** The student writes a two-sentence entry, and the skill handles formatting and appending. The design is deliberately light and scoped to the single case, so the plugin's CLAUDE.md configuration file is not heavily read.

**When other client work happens.** The skill operates alongside /client-letter and /status client. It is the one to use for logging a call or client email, reviewing the log, or asking "what did we tell [client] last time".

**Before a client call, or on picking up a case mid-semester.** The `--read` flag prints the most recent N entries, with a default of 5.

**At handoff.** The `--summary` flag condenses the log into one paragraph that gives the most recent contact, the total number of entries, the common medium, any action items still open on the student's side and any unanswered communications. That paragraph feeds /semester-handoff and /status. The skill counts continuity among its purposes, because the next semester's student reads the log instead of re-asking questions the client has already answered.

**For the client file.** The skill says law school clinics have obligations to maintain complete client files and treats communication history as part of those files.